**Setting the allowed files path for Claude over MCP**

When Claude is given secure file operations through the Model Context Protocol (MCP), the path of the allowed files is passed as a command argument, directly after the pinned package name. The server that takes this argument is the Filesystem reference server, configured with this entry under `mcpServers`:

```json
"filesystem": {
  "command": "npx",
  "args": [
    "-y",
    "@modelcontextprotocol/server-filesystem@2.4.1",
    "/path/to/allowed/files"
  ]
}
```

Replace `/path/to/allowed/files` with the real path. An exact version such as `2.4.1` should always be specified and refreshed after security fixes, though dependencies are outside its reach.